**Q: I've got a list of tool calls from one Claude response in my Python script, and I'm looping through them one by one. They're all slow lookups. How can I run them together?**

Give each call its own thread with Python's `ThreadPoolExecutor`:

```python
calls = [b for b in resp.content if b.type == "tool_use"]

with ThreadPoolExecutor() as pool:
    results = list(pool.map(run_tool, calls))
```

`resp` is the Messages API response, and `run_tool` is your function that runs one tool call and returns its result. When each call spends most of its time waiting on another system, the waits overlap instead of adding up.

This is usually safe for calls that only read data and don't depend on each other. For tools that change data or need a set order, running them one after another might be better.